**Platforms supported by `@anthropic-ai/claude-code`**

`@anthropic-ai/claude-code`, the npm package for Claude Code, installs on eight platforms: `darwin-arm64`, `darwin-x64`, `linux-x64`, `linux-arm64`, `linux-x64-musl`, `linux-arm64-musl`, `win32-x64`, and `win32-arm64`. The native binary for each platform is shipped as an optional dependency of the package. For that reason, the package manager doing the install must be configured to allow optional dependencies.